**I exported the Credit burndown CSV from the Analytics page in Claude for Government, and the spend is higher than what the Analytics API gives me for our organization. I assumed the CSV was just us. Isn't it?**

Not if your organization shares a billing account. The **Credit burndown** chart and its CSV file count the spend of all organizations on the billing account together, apart from deactivated ones. An admin API key from the organization admin portal reads only its own organization, so the two can cover different sets of organizations and their totals can differ.

To check the API's numbers against the Analytics page, use the **Breakdown** tab instead. For the same UTC days, its totals match the ones that the API returns.